**Tracing where a rejected thread change came from**

A turn fails after your agent modifies its settings mid-conversation on Claude's beta message threads (header `message-threads-2026-08-12`). Which side said no? It depends on what changed, given that the thread already has a response. If the system prompt or tool list differs, the refusal came from the SDK helper, which won't run a turn with new `system` or `tools`. If a fixed field differs, the rejection came from the API itself. Either kind of change needs a new thread.